The "Export data" button starts a Claude data export of an individual user's account information and chat history. It is reached through Settings > Privacy, on either the Claude web app or Claude Desktop. Claude for iOS and Claude for Android can't run an export. After the user clicks the button and the export is processed, a download link arrives by email.